**Is a Claude Code self-hosted environment a full on-premises install, with the scheduler and web interface on our servers?**

No, it moves one piece. A Claude Code self-hosted environment brings session execution into your network: runners, the programs you deploy on your own hosts, claim cloud sessions and run Claude Code there. The control plane stays Anthropic-hosted. Session orchestration, queueing and the claude.ai interface all continue to run on Anthropic's infrastructure, and your runners reach the control plane by polling `api.anthropic.com` over outbound HTTPS. The feature is in public beta on Team and Enterprise plans and is off by default.